The local test suite for a knitting-pattern generator suddenly can't reach Claude. Nothing in the code changed; the developer only signed in that morning to look at a message Anthropic had flagged.

That sign-in is the cause. On Claude Platform, reading the flagged messages of a Safety Case (a record Anthropic sends for investigation) through the beta Safety Cases API can start with `ant auth login --profile flagged-messages --scope flagged_messages:read`. The command makes `flagged-messages` the active profile for every client on the computer. Its token does nothing except read flagged messages, so other requests that use it fail.

Once the reading is finished, the developer signs out of that profile and switches back to the CLI profile used before:

```bash
ant auth logout --profile flagged-messages
```

A developer who has no other profile runs this instead:

```bash
ant auth logout --all
```